# Meeting minutes: releasing a code review Agent Skill on three Claude models

**Topic.** Whether the draft code review Agent Skill, a `SKILL.md` file of instructions for Claude, is ready to be used with Claude Haiku, Claude Sonnet and Claude Opus.

**1. The draft**

```markdown
## Code review process

1. Analyze the code structure and organization
2. Check for potential bugs or edge cases
3. Suggest improvements for readability and maintainability
4. Verify adherence to project conventions
```

One attendee proposed replacing the list with a fixed script. The group declined. High freedom, meaning text-based instructions that give general direction and trust Claude to find the best route, suits tasks where several approaches are valid, where decisions depend on context, or where heuristics guide the work. Code review is that kind of task.

**2. Readiness**

A good Skill is concise, well-structured and tested with real usage, so that Claude can discover it and use it effectively. The group agreed that the draft meets the first two qualities. It has been tried only on Claude Opus.

**3. Why one model is not enough**

A Skill is an addition to a model, so its effectiveness depends on the model underneath. Instructions that work perfectly for Claude Opus might need more detail for Claude Haiku.

**Actions**

- Run real reviews on Claude Haiku (fast, economical) and record whether the Skill supplies enough guidance.
- Run them on Claude Sonnet (balanced) and record whether the Skill is clear and efficient.
- Run them on Claude Opus (powerful reasoning) and record whether the Skill avoids over-explaining.
- Because a single Skill will serve all three models, revise toward wording that works well with every one of them.